Dispatchers at a school bus company sign off on route changes that an agent proposes. Overnight nobody is at the desk, and sometimes the approval pop-up crashes. The developer needs a safe answer for both cases.

With Claude Managed Agents and async tools (a session created with `async_tools={"type": "enabled"}`), a tool call whose `evaluated_permission` is `ask` is answered with a `user.tool_confirmation` event. Its `result` is `"allow"` or `"deny"`. In the Python code below, `approve()` is the developer's own function: it asks a person or applies a rule, and it should deny when unattended. An exception from it also becomes a denial.

```python
try:
    result = "allow" if approve(call) else "deny"
except Exception:
    result = "deny"
reply = {"type": "user.tool_confirmation", "tool_use_id": call.id, "result": result}
client.with_options(max_retries=100).beta.sessions.events.send(session.id, events=[reply])
```

The pending approval holds only this call, and the agent's other work goes on while the dispatcher decides.